**I redirected stdout of my self-hosted Claude Managed Agents server to a file to capture the log, and no log lines land in it. Wrong stream?**

Yes. The server writes its log to standard error, so capture that stream instead. If you run the server under Docker, Kubernetes, or a service manager, that system collects the log from standard error for you.

You can also have the server send its log lines to your OpenTelemetry collector:

```
OTEL_LOGS_EXPORTER=otlp
```

With that environment variable set, the collector receives the lines in addition to standard error. Keep in mind that the log lines can identify people.